**What comes back when you fetch a flagged message**

Retrieving a flagged message with the Claude API's beta Get Review Item endpoint (`GET /v1/compliance/review/items/{item_id}`) tells you the sending organization's UUID (`organization_id`), when Anthropic received the call (`created_at`), the attributed user profile (`user_profile_id`, a `uprof_...` ID, or null if none was recorded) and the workspace (`workspace_id`, a `wrkspc_...` ID, or null if the item isn't attributed to one). It also carries `item_id`, `actor`, `details`, `read_reason` and `content_expires_at`. All of this forms a `BetaComplianceReviewItem`, marked by `"type": "compliance_review_item"`.